**Plugin-settings skill, complete parsing script: how does it open, and what order do the steps run in?**

The complete example in `parsing-techniques.md`, part of the plugin-settings skill in Anthropic's plugin-dev toolkit for Claude Code, opens like this:

```bash
#!/bin/bash
set -euo pipefail

# Configuration
SETTINGS_FILE=".claude/my-plugin.local.md"
```

The path `.claude/my-plugin.local.md` is a sample, kept in a variable that later lines reuse. From there the script works in sequence. First it either applies defaults, when the settings file is absent, or parses the file's YAML frontmatter. Parsed values are then validated. Next comes an early exit if the plugin is disabled. Only after those steps does the script act on the settings it loaded.